For a quick experiment, a Claude Managed Agents agent can be set up directly instead of being synced from repository files with `ant apply`. Doing so leaves the bookkeeping to the developer, who has to note the agent's ID and supply it for later changes. In Anthropic's `ant` CLI, the definition is fed as a heredoc to `ant beta:agents create <<'YAML'`, and subsequent edits go through `ant beta:agents update --agent-id ... --version N`.